The `read:compliance_user_data` scope, when granted to a Compliance Access Key for the Compliance API, opens every chat, file, project and session transcript in each organization that the key covers. This includes content that the primary owner has never seen. A key with such reach should be handled the way production database credentials are, which means keeping it in a secrets manager.